Roadmap, pricing, legal and security are the four topics that may need review before a researched answer reaches a customer, so Claude is directed to flag them. The same step has Claude point out any difference from what the customer may have been told before, propose suitable caveats, and offer to draft the customer response. It applies when the research is meant to answer a customer's question, and it comes from the customer-research skill in Anthropic's customer-support plugin.